**Reply to a forum question: "Why does my Managed Agents outcome keep revising?"**

> My agent on Claude Managed Agents (beta) cleans a supplier price list. The grader keeps sending it back, and the heartbeats tell me nothing. My rubric says "data looks good" and "file is tidy."

Start with what you are seeing. Each `needs_revision` result on `span.outcome_evaluation_end` sends the agent into another iteration. A `satisfied` result would be terminal for the outcome and put the session in `idle`. Your loop continues because the grader, a separate context window that scores the work against your rubric, is not yet returning that verdict.

The heartbeats will not help. `span.outcome_evaluation_ongoing` gives you the `outcome_id` and proof that grading is running. The reasoning behind it is opaque. Log the `explanation` field from each `span.outcome_evaluation_end` instead, since that is where the verdict is explained.

The likely cause is in the two lines you quoted. Every criterion is scored on its own, and vague criteria make the loop noisy. Swap them for explicit statements a grader can check:

| Current wording | Gradeable wording |
|---|---|
| data looks good | CSV has a numeric `price` column |
| file is tidy | Every row has a non-empty `supplier` value |

If you find it hard to list what "good" means, take a price list your team already accepted, ask Claude to analyze it, and turn the analysis into your rubric. Send the new version in the `rubric` field of `user.define_outcome`, and do that only after the current outcome has reached a terminal result, because a session runs one outcome at a time.